**Is tagging a claude.ai project through the Admin API a single call, or is there legwork first?**

Some lookups come before the call that sets the tag. With Claude Enterprise project tags (beta), start by looking up the tag key, the category you report on, such as `cost_code`. Next, check whether that key takes only the values on its own list. If it does and your code, say `CC-2075`, isn't there yet, add it. Third, find the ID of the project. The last step is setting the tag on that project. From then on, reports count the project's usage under the value you set. The second step drops out when the key doesn't need the value added.